The Step 4 quality checklist of the clinical-trial-protocol skill, in Anthropic's anthropics/life-sciences repository, includes two items about sample size. The calculation must have completed successfully, or the fallback must have been used with a disclaimer. The protocol's sample size section must also use the actual values from the calculation JSON file. The checklist words them as follows:

```
- [ ] Sample size calculation completed successfully (or fallback with disclaimer)
- [ ] Sample size section uses actual values from calculation JSON file
```